**Q: I assumed `createTable` in the S&P Global tear-sheet skill was only for numbers, so an ownership table needs custom code. Correct?**

That's mistaken. The tear-sheet skill in the S&P Global plugin (anthropics/financial-services) tells Claude to call its docx-js helper `createTable(headers, rows, options)` for all tabular data, including financial summaries, trading comps, M&A activity, relationship tables and funding history. Non-numeric tables such as relationships or ownership render correctly because the function right-aligns only cells holding numeric values:

```javascript
function isNumeric(val) {
  if (typeof val !== "string") return false;
  const cleaned = val.replace(/[,$%()]/g, "").trim();
  return cleaned !== "" && !isNaN(cleaned);
}

const align = colIdx > 0 && isNumeric(cell)
  ? AlignmentType.RIGHT
  : AlignmentType.LEFT;
```

One case takes an option. For M&A activity tables in the IB/M&A (investment banking) template, Claude passes `{ accentHeader: true }`:

```javascript
createTable(headers, rows, { accentHeader: true });
```